"Checking the administrator's NAV" is a fund finance use case in Anthropic's guide "The AI investment firm", where NAV stands for net asset value. The guide divides the work between code and agents. Code reconciles positions, prices, accruals, and fees against the fund administrator's NAV. Agents then propose a root cause for each break, that is, each item where the figures fail to reconcile.